**Q: The litigation-legal intake has a conflicts step, so `/matter-intake` runs the conflicts check for me, doesn't it?**

It does not. The `/matter-intake` skill in Anthropic's claude-for-legal repository only records the conflicts check: the result, the status, the method and the entities checked. The actual clearance happens in whatever system, or judgment, the house practice profile declares. The skill looks up that conflicts method in the plugin's CLAUDE.md configuration file.

If the user says "cleared," the skill takes that at face value and captures the metadata, such as who cleared the matter and on what date. A `cleared` status in the matter's records therefore reflects what the user reported, not a check that the skill performed.